Blaming the model is the natural reaction when a Claude app gets more expensive right after a model or effort change, yet the cause may lie elsewhere. A prompt cache that worked before the change can be invalidated by it without any announcement, and the higher bill then resembles a trait of the new configuration. Before recording that configuration as costly, the team should confirm the cache is still healthy. Repeating this at every step is the cache re-verification built into the model × effort walk.